**Scribe MCP: What the Connection Gives Claude**

Scribe MCP is a listing in the Claude marketplace, found at claude.com/marketplace/plugins/scribemcp. It connects Claude to three kinds of material held in Scribe: work optimization insights, mapped workflows and Scribe guides. The listing page carries an "Add to Claude" link.

The listing makes a specific argument about why this material matters. It says that connecting Scribe securely gives Claude "the info your AI programs are missing," and it identifies that information as "a structured record of how your team’s work actually gets done, built from real work rather than documentation." The contrast is between two origins for knowledge about a process. One is documentation, and the other is the real work that a team carries out. By the listing's account, Scribe's record comes from the second.

Once Scribe MCP is connected, Claude can do three things with the record. It can search guides and documents, it can explore mapped workflows, and it can review automation opportunities, which come ranked. The listing names two purposes for these abilities. The first is to help a user decide what to automate next. The second is to give agents grounded context.

Availability is limited to particular Scribe customers. Scribe MCP is offered to those on Optimize, or on Capture (Enterprise Grid / Global). The parenthetical qualifies Capture, so a Capture customer should check for Enterprise Grid or Global before planning to use the connection.